A .NET team maintains a warehouse dashboard in which Claude can place restocking orders. A manager must be able to decline an order. The team's first attempt watched the loop, spotted the order call and pushed its own messages, but the order was placed regardless.

The dashboard uses the tool runner in the Claude API's C# SDK, a beta helper that calls the API, executes tools and sends their results back to Claude. In C#, `runner.PushMessages(...)` does not stop the tool function from running, so it cannot serve as a veto.

The fix is to move the gate into the tool's `Run` method. That method checks the manager's decision first, and on refusal it returns a "user declined" result without placing the order. Claude receives that as the tool's result. Gating inside the function works in every SDK, and a manual loop is the recommended route for human approval generally.